At an online retailer, developers authenticate Claude Code with an API key or a helper script that supplies credentials. Their administrator, Fatima, had forced a login method and organization on the machines, and those developers found their credentials blocked.

The managed settings `forceLoginOrgUUID` and `forceLoginMethod` block `ANTHROPIC_API_KEY`, `ANTHROPIC_AUTH_TOKEN` and `apiKeyHelper`. When developers in her Enterprise Admin Console organizations use any of those three, Fatima should remove both force-login keys and set `allowedAdminConsoleOrgUUIDs` instead. That key, which requires Claude Code v2.1.336 or later, lists the Enterprise Admin Console organizations whose settings the machine accepts and refuses sign-ins to any others.

```json
{
  "allowedAdminConsoleOrgUUIDs": ["xxxxxxxx-xxxx-xxxx-xxxx-xxxxxxxxxxxx"]
}
```

It belongs in the MDM policy if the machine has one, otherwise in a managed settings file. Claude Code ignores it in a source that also sets `forceLoginOrgUUID`, and it doesn't limit claude.ai or Claude Console logins.